Yuki recently took over IT administration at a dental practice group. The handover notes say only that "someone signed the health data agreement online", and she has been searching old email for confirmation.

The Compliance API activity feed is the better place to look. It uses the activity type `org_hipaa_self_serve_enabled` to record that a primary owner accepted the Business Associate Agreement and enabled the HIPAA configuration for the organization through the self-serve flow.

```
GET /v1/compliance/activities?activity_types[]=org_hipaa_self_serve_enabled
```

The returned activity includes an `actor` field and an optional `created_at` field, which Yuki can use to fill in her notes. This type is specific to the self-serve flow. Enabling the unified HIPAA configuration, which covers unified Claude, Claude Code cloud sessions and other cloud features, is logged separately as `org_hipaa_full_configuration_enabled`.